A math tutoring site has a home-made function that guesses how hard each problem is and assigns the model a number of tokens to reason with. The developer wrote it for an earlier Claude model and is now pointing the site at Claude Fable 5.

That function belongs to extended thinking, the manual `budget_tokens` mode on earlier models. Claude Fable 5 uses adaptive thinking, in which the model decides how much to think, and on Claude Fable 5 it is always on. The control that steers adaptive thinking is the effort parameter. On the Claude API its default for Claude Fable 5 is `high`, so tutoring requests that leave effort unset run at `high`. The developer can stop computing token budgets per problem and use effort to influence how much Claude Fable 5 thinks.